**Glossary of terms in the Claude usage report (legacy Usage and Cost API)**

**Usage and Cost API.** A legacy part of the Admin API that gives Claude Console organizations historical usage and cost data. Claude Enterprise organizations can't call it. They use the Usage and Cost Analytics API (beta), as should new integrations and Claude Platform on AWS.

**Usage endpoint.** The path `/v1/organizations/usage_report/messages`. Call it to learn how many tokens the organization used, with breakdowns by model, workspace, and service tier.

**Token types.** The four measurements in a usage report. Output tokens are one, and the remaining three are uncached input, cached input, and cache creation.

**Server tool usage.** Use of server-side tools, with web search as an example. The usage endpoint tracks this in addition to tokens.

**Dimension.** An attribute that a report can be narrowed or split by. Seven exist: speed, data residency, context window, service tier, model, workspace, and API key.

**Filtering.** Restricting the report to chosen values of a dimension, as in `service_tiers[]=batch`. All seven dimensions can be filtered.

**Grouping.** Splitting the results along a dimension, as in `group_by[]=model`. The same seven dimensions can be grouped.

**Time bucket.** The fixed interval that usage is aggregated into, selected with `bucket_width`.

**`1d`.** Daily buckets, the fit for a weekly or monthly report.

**`1h`.** Hourly buckets, used to see daily patterns.

**`1m`.** One-minute buckets, used when the analysis has to reach the level of individual minutes.